Claude 2.0 was one of three models that Anthropic retired on July 21, 2025; the other two were Claude 2.1 and Claude Sonnet 3. Retirement had a direct effect on API traffic. Starting that day, all requests to any of these three models returned an error.